**A coworker has `/ship` in Claude Code, but on my laptop it isn't there. I'm new to this. What should I try first?**

Update first. `/ship` is the Claude Code command that opens a pull request and keeps working on it, and when it's missing on your own machine the first step is this shell command:

```bash
claude update
```

Then quit and start `claude` again. If you work in VS Code or the Desktop app, update the extension or the app instead and begin a new session. Should the command still be absent, quit and launch `claude` one more time, because a new feature sometimes appears only on the second start.